# Worked Example: One Cell-Counting Measurement Through `flatten_asm`

The instrument-data-to-allotrope skill (bio-research plugin, anthropics/knowledge-work-plugins) has a flattening guide whose function `flatten_asm` turns hierarchical ASM JSON into table rows. This trace follows one measurement from the guide's cell-counting sample, run with its usage pattern: load the file with `json.load`, flatten it, and write a CSV.

```python
with open("asm_output.json") as f:
    asm = json.load(f)

df = flatten_asm(asm, "cell-counting")
df.to_csv("flattened_output.csv", index=False)
```

**Device columns.** The aggregate document's `device-system-document` holds `device-identifier` "VCB001" and `model-number` "Vi-CELL BLU". They land in `instrument_serial_number` and `instrument_model`.

**Run columns.** From `measurement-aggregate-document`, `analyst` "jsmith" goes to `analyst`, and `measurement-time` "2024-01-15T10:30:00Z" goes to `measurement_datetime`. Together with the device values they form a common dict that is copied into the row of every entry in `measurement-document`.

**Measurement columns.** The first entry is:

```json
{
  "sample-identifier": "Sample_A",
  "viable-cell-density": {"value": 2500000, "unit": "(cell/mL)"},
  "viability": {"value": 95.2, "unit": "%"}
}
```

Each field passes through this loop:

```python
for key, value in meas.items():
    if isinstance(value, dict) and "value" in value:
        # Value datum pattern
        col = key.replace("-", "_")
        row[col] = value["value"]
        if "unit" in value:
            row[f"{col}_unit"] = value["unit"]
    else:
        row[key.replace("-", "_")] = value
```

A dict containing a `value` key is what the code calls the "value datum pattern". Two fields here match it, so `viable_cell_density` receives 2500000 with `viable_cell_density_unit` set to "(cell/mL)", and `viability` receives 95.2 with `viability_unit` set to "%". The unit column appears only when a `unit` key exists. The plain string "Sample_A" does not match, so it is copied unchanged under `sample_identifier`, its key with the hyphen converted to an underscore.